`processed_at` and `id` are the two fields that the loops of a Claude Managed Agents reconnect test before doing anything else, one field per loop. In TypeScript, the loop over `events.list()` history begins with:

```ts
if (!event.processed_at) continue
```

An entry without that timestamp is still queued, and the stream sends it once it is processed. The loop over the live stream begins with a different guard:

```ts
if (!('id' in event)) continue
```

Entries without an `id` are live previews, and they cannot be deduplicated by ID.